A contributor writing error handling for the Anthropic C# SDK shouldn't map HTTP statuses to exceptions by hand, because that job stays with `AnthropicExceptionFactory`. When one exception leads to another, the original is preserved as `InnerException`. For SDK conditions, the contributor picks from the exception types already present instead of introducing new ones or throwing exceptions from the .NET base class library (BCL). These expectations for new code come from the CLAUDE.md guide in anthropics/anthropic-sdk-csharp.